# Glossary: message thread error codes and who handles them

These entries cover message threads (beta), the Claude Messages API feature that stores a conversation for a short time. "The helper" means the object returned by `client.beta.messages.thread(...)` in Anthropic's Python and TypeScript SDKs.

**`thread_not_found`, `thread_already_continued`, `thread_continue_in_flight`.** The helper treats these three alike: it replays the conversation, one time, from the full copy it holds. That copy lives in process memory only, so an application whose conversations must outlast the process stores the messages itself.

**`thread_fingerprint_mismatch`.** A 400 saying that a request altered a *fixed field*, one whose value must match on every request of the thread. The error names the offending fields, and by default it reaches application code. The fixed fields are:

- `model`, `tool_choice`, `thinking`, `context_management` and `output_config`
- `mcp_servers`, with each server's authorization token exempt
- the `skills` in `container`
- top-level `cache_control`
- the set of `anthropic-beta` values

An existing thread cannot adopt a new value for any of them. If the change was intended, such as moving to another model or adding a beta, send a create request (`"thread": {"type": "create"}`) that carries the whole conversation and the new value, which starts a new thread.

**`thread_unsupported_request`.** The API is refusing to thread the request. Threads can be refused, for example, for an organization with HIPAA readiness enabled. By default the error reaches the caller. A helper created with the value `"continue_unthreaded"` responds by sending without `thread`. The option name differs by language:

| SDK | Option |
| --- | --- |
| Python | `unsupported_request_behavior="continue_unthreaded"` |
| TypeScript | `unsupportedRequestBehavior: "continue_unthreaded"` |